**Runbook: the session is idle and nobody answered**

*Applies to:* Claude Managed Agents (beta header `managed-agents-2026-04-01`), custom tools, Python SDK.

*Alert.* After you adopted a tool runner, a session emits `session.status_idle` with `stop_reason.type` equal to `requires_action` and makes no progress.

*Step 1: confirm the version.* Tool runners and environment workers honor `allow`, `ask` and `deny` from Python SDK 2.16.0 onward. The equivalent floors are 1.16.0 for the TypeScript SDK and 2.17.0 for the Go SDK.

*Step 2: inspect each waiting call.* Take the IDs in `stop_reason.event_ids` and look at `evaluated_permission` on each call individually (`evaluatedPermission` in Java and PHP services, `EvaluatedPermission` in C# and Go). The list can also hold custom tool calls that are waiting for a result.

*Step 3: answer the `ask` calls.* A current runner leaves approval to you, so an unanswered `ask` stays open until your application sends the confirmation:

```python
client.beta.sessions.events.send(
    "sesn_011CZkZAtmR3yMPDzynEDxu7",
    events=[
        {
            "type": "user.tool_confirmation",
            "tool_use_id": "sevt_011CZkZbMpR8aS3Wtv5Yq2Ln",
            "result": "allow",
        },
    ],
)
```

Send confirmations only for `ask` calls. The API returns a 400 error for any other call.

*Step 4: do not clear the backlog by running everything.* A call may execute when it evaluated to `allow`, or when it evaluated to `ask` and you approved it. Nothing else qualifies, and even a qualifying call is skipped if it closed first, as can happen after an interrupt.

*Permanent fix.* Add a handler that sends a `user.tool_confirmation` for every `ask` call, alongside the runner or worker.